Consider a Claude API agent with detailed guidance for writing release notes and separate guidance for reviewing database migrations. Neither set is useful while the agent is doing the other job. The better arrangement leaves a description of each in context by default and lets Claude open the full text once a matching task comes up. Skills work this way: each body of instructions becomes its own folder holding a `SKILL.md`.